Version 2.1.287 is the minimum Claude Code release for running the mods, meaning plugins with a hooks module, that Anthropic shares in its anthropics/claude-code-playground GitHub repository. On 2.1.287 and newer, mods are loaded by default. That requirement covers everything in the repository's `claude-code/mods/` folder, namely `token-weather`, `blast-radius` and `replay-theater`.